**Claude Science gave me a figure and a number I'd like to present. How can I tell whether they're right?**

Start by asking Claude how the number or figure was made. Then, after the code has run, use the Reviewer, which you'll find in the chat's activity panel. The Reviewer checks Claude's claims and figures against the code and the output that the code produced.

Both steps help you trace a result back to the code behind it, but they don't replace your own check. Claude can make mistakes, so verify any Claude Science result yourself before you rely on it.